Sparing users the Connect button for a remote MCP server became possible in Claude Desktop v20.10192.0 (2026-12-29). The administrator changes the server's remote entry in the `managedMcpServers` managed configuration key. An incomplete setup has a cost, since an entry missing what the option requires isn't loaded at all. The option that goes through the organization's identity provider is `oauth.enterpriseManaged`, and the one for Windows is `oauth.autoConnect`.